**Q: I'm new here. I have a big pile of reference documents for a course I'm building. What's an efficient way to get Claude to work with all of it?**

Put the documents in a Claude project. Projects use retrieval-augmented generation, or RAG, which means only the relevant content gets loaded into the context window. The context window is the amount of information Claude can work with in a single chat, and its size is fixed for your plan. Because RAG is selective about what fills that space, Claude can handle larger amounts of information more efficiently. Using projects well helps with your usage limits too, especially if you clean out files you've stopped using.